The Intermediate level of Anthropic's Prompt Engineering Interactive Tutorial, a course on prompting Claude that is no longer maintained, spans four chapters. Chapter 4 is Separating Data from Instructions. Chapter 5 is Formatting Output & Speaking for Claude. Chapter 6 is Precognition (Thinking Step by Step), and Chapter 7 is Using Examples. The level falls between the Beginner and Advanced chapters.